Streaming is a Claude API feature that lets the model start sending back its response before the full output is complete. Users see the output in real time, which can significantly improve how responsive an application feels. With streaming enabled, the application can process output as it arrives, updating its user interface or performing other tasks in parallel.